**Hi! First time setting up access. Some teammates should have different permissions than others on our self-hosted Claude Managed Agents server, and our directory already sorts people into groups. Can the server reuse that?**

Yes, through single sign-on, provided your identity provider uses OpenID Connect. With this optional feature, the self-hosted server accepts tokens that your identity provider issues and assigns roles according to group, so your existing grouping can drive who gets which role.

Setting it up doesn't retire the server API key. That key continues to work alongside the identity provider's tokens, so clients that already authenticate with it can keep doing so. Single sign-on of this kind is one of the features that only a self-hosted server has, and the hosted service doesn't offer it.